# Decision Guide: Where Does This Content Belong in an Agent Skill?

Authors of Agent Skills on Claude Platform have four places to put material. Progressive disclosure, the practice of letting Claude load detail only when it is needed, decides which place fits. The examples use a Skill stored in a directory named `pdf/`.

| The content is... | Put it in | When it is used |
|---|---|---|
| What Claude needs to decide whether to select the Skill | `description` in the frontmatter | Pre-loaded at startup |
| Main instructions and pointers to detail | The `SKILL.md` body | Loaded when the Skill is triggered |
| A form-filling guide, API reference or usage examples | `FORMS.md`, `reference.md`, `examples.md` | Loaded as needed |
| A utility such as `analyze_form.py` | `scripts/` | Run, not loaded |

**Does it help with selection?** Each Skill has a single `description` field, and Claude may be choosing among 100+ Skills. Give that field enough detail for the choice and leave implementation details to the rest of `SKILL.md`.

**Does it orient Claude?** Treat `SKILL.md` as an overview, much like the table of contents in an onboarding guide: it points to detailed materials that Claude can open when the task requires them.

**Is the body getting long?** For optimal performance, keep the `SKILL.md` body under 500 lines. Begin splitting content into separate files as the body approaches that limit.

**Is it executable code?** The `scripts/` folder can hold a form filling script, `fill_form.py`, and a validation script, `validate.py`, alongside `analyze_form.py`.